`ProjectRetrieveResponse` is the Claude Compliance API object that carries detailed project information. Among its fields are `name`, `description`, `instructions` (the project's custom instructions or prompt), `attachments_count` (the number of attachments), `created_at` (the creation timestamp), `href` (a URL to view the project in claude.ai, or null) and `organization_uuid` (the organization the project belongs to). The `organization_id` field, a tagged ID, is deprecated.